Marcus is drafting an internal proposal on Claude Code policy for his university's research computing group. He needs a clean way to separate the options that live on each laptop from the one that comes from somewhere else.

Claude Code has terms for that split. **Endpoint-managed settings** is the shared name for two mechanisms: MDM or OS-level policy, and the file-based `managed-settings.json`. They are grouped because in both cases the policy is stored on the developer's device.

**Server-managed settings** are the contrast. There Claude Code fetches the policy, which an administrator delivers in the claude.ai admin console or on a self-hosted Claude apps gateway.

So in Marcus's proposal, a Jamf configuration profile and a file at `/etc/claude-code/managed-settings.json` both go under the endpoint-managed heading, while a policy edited in the claude.ai admin console goes under server-managed.